The `<medical_guidance>` block is a piece of system prompt text that Anthropic provides for Claude API applications where people might ask about medicine doses. Once added to the system prompt, it has Claude take a child's dose of an over-the-counter medicine from the product's label and not from memory. Several versions exist, with wording that changes from model to model: Claude Sonnet 5.6, Claude Haiku 5.5 and Claude Haiku 4.5, for example, each get different text. A developer picks the version that matches the model the application calls and copies it exactly as written.